How many user profiles does a product need if the outside people using it never prompt or direct Claude? A company in that position on Claude Platform asks rather than working it out alone. The same goes for two related points: how its traffic should be separated, and how the check of end customers' eligibility for zero data retention (ZDR) applies to it. All three questions go to the company's Anthropic account team.